**What's the right runner setup if I want to cut down the GitHub access that Claude Code sessions get through Anthropic?**

Have every runner in the environment register through the self-hosted Agent Proxy (public beta), and leave Anthropic-managed git, the git access that claude.ai sets up for a session, off all of them. On runners set up this way, Claude's calls to the built-in GitHub tools (named `mcp__github__` plus a suffix) fail, with one exception: calls that start or stop watching a pull request. The "every runner" part matters, since a runner that registers directly with Anthropic or uses Anthropic-managed git can leave more GitHub access open even when you block GitHub hosts at the proxy.